The name `anthropicaws` seen in calls like `anthropicaws.NewClient(ctx, cfg)` is an import alias in the Anthropic Go SDK. It stands for the package that supports Claude Platform on AWS (available in beta). The alias prevents a name collision with `github.com/aws/aws-sdk-go-v2/aws` in a file that imports both packages.

```go
import anthropicaws "github.com/anthropics/anthropic-sdk-go/v2/aws"
```